The newest hire at a film-subtitling studio has been asked to tidy the list of automated jobs that reach Claude. She has no admin role, and she assumes a limited token for her own workspace will be enough.

That token doesn't meet the requirement. The Admin API endpoints on Claude Platform that manage Workload Identity Federation (WIF) service accounts, issuers and rules require an OAuth bearer token carrying the `org:admin` scope on every request. Anthropic grants that scope only to users and service accounts that hold the admin role, so she needs the role or must hand the work to someone who has it.

A workspace doesn't narrow such a token either. The `org:admin` scope grants access to the whole organization, and the WIF endpoints ignore any workspace binding. The studio should treat whoever holds the token as having organization-wide reach.